Spending on a Claude Managed Agents (beta) multiagent session, including whatever its workflow runs consume, can be capped when the session is created. The dollar figure has to be converted to cents and quoted as a string: $25.00 becomes `"2500"`, just as $5 becomes `"500"`. Writing `"25"` would mean 25 cents. The Python SDK takes the cap as the `budget` argument of `client.beta.sessions.create`:

```python
budget={"type": "limit",
        "max_list_cost": {"amount": "2500", "currency": "USD"}}  # $25.00
```